**Q: One of my hooks takes several minutes. Will a host app running Claude Code decide that the turn has hung and end it?**

A heartbeat was added to prevent that. Claude Code 2.1.323 (November 12, 2026) introduced a progress heartbeat, a periodic signal that work is still going, sent every 30 seconds while hooks run long. It applies to `claude -p` runs and SDK sessions. The purpose is that a host such as Claude Desktop won't end the turn as hung while the hook is still working. One condition applies: the host benefits once it includes this version. For Claude Desktop, that means the protection starts when the app includes Claude Code 2.1.323.